**Faster answers with no specific deadline**

Sometimes you want a lead-and-helpers Claude team to finish earlier but have no target time to give it. For that case, the Claude Cookbook's latency multi-agent notebook (default model `claude-fable-5-1`) points to the option with nothing to tune: show the agents a shared clock and end their prompts with a single time-matters sentence, which it calls latency pressure. Verify answer quality on your own workload, because the small impact its authors report comes from experience and is not measured in the notebook. Results may differ on Claude Opus 5 and earlier models, which have not been fully tested.